Devon does data work on a Windows desktop and lives in PowerShell. He has installed Claude Code before with `irm https://claude.ai/install.ps1 | iex`, which gave him the latest version, but this time he wants the stable release and has no idea where the word `stable` would go in that line.

In Windows PowerShell, the Claude Code native installer takes a channel or version when you turn the downloaded script into a scriptblock, a block of PowerShell code that can be invoked with arguments, and call it with `&`:

```powershell
& ([scriptblock]::Create((irm https://claude.ai/install.ps1))) stable
```

The final word is the argument. Replacing it with a version number installs that exact release:

```powershell
& ([scriptblock]::Create((irm https://claude.ai/install.ps1))) 2.1.89
```

If Devon picks `stable`, that channel becomes the default his installation follows for auto-updates.